During a run, `/claude-api managed-agents-secure` (from the `claude-api` skill bundled with Claude Code) only reads. It fetches the guide "Secure your Managed Agents deployment", then looks at the Claude Managed Agents (beta) agent, its recent sessions, its scheduled deployments, and the environments and vaults these use. By default it also searches files in the current folder for text that looks like a secret key and lists nothing but the names of matching files. Ask it not to, and it omits that search. Nothing is modified.